**`claude -p --resume ... --rewind-files ...`**

This Claude Code CLI command rewinds files to a checkpoint from a Claude Agent SDK session:

```bash
CLAUDE_CODE_ENABLE_SDK_FILE_CHECKPOINTING=true claude -p --resume <session-id> --rewind-files <checkpoint-uuid>
```

`--resume` takes the ID of the session, and `--rewind-files` takes the checkpoint UUID, meaning the UUID of the user message for a prompt that started a turn. The environment variable in front is required when you run `claude -p` directly. Checkpointing tracks changes made through the Write, Edit and NotebookEdit tools, and subagent edits aren't tracked.